"Transform Legacy Systems into Strategic Assets: Code Modernization with AI" is a webinar presented jointly by Anthropic and Deloitte and offered on demand. Its subject is how leading enterprises are using agentic AI to accelerate modernization initiatives. The range of projects it addresses runs from legacy COBOL migrations to microservices transformations. Speakers come from both Deloitte Consulting LLP and Anthropic.